A developer whose tool returns `tool_reference` blocks might add a sentence of explanation to the same tool result. The Claude Messages API refuses that combination, and it refuses an image or a document in that position too. The result's `content` must be cut down to the `tool_reference` blocks and nothing else. If Claude still needs the removed material, it can be returned from a later tool call. When the combination appears in a call's single final result, the request fails with a 400 whose message includes `cannot be mixed with other content`.